**Q: `issuance_path` on token mint events: what is it, and why do some say "unspecified"?**

On a `ccr_agent_proxy_anthropic_oidc_token_minted` activity, which the Compliance API records when the Claude Code agent proxy mints a short-lived identity token, `issuance_path` says which record of the issuance this particular event is. It takes four values: "broker_report", "direct", "proxy_record" and "unspecified".

You see "unspecified" on events published before the field existed, so older results from `GET /v1/compliance/activities` carry it. The field matters because other fields depend on it. For example, `report_id` is present only on `broker_report` events, while `token_jti` is set only on `proxy_record` or `direct` events.